**What the Compliance API Activity Feed holds, and when**

The Activity Feed is the event log of Anthropic's Compliance API, served at `GET https://api.anthropic.com/v1/compliance/activities`. It covers six broad kinds of activity across an organization: authentication, chat, file, project, administrative, and platform activity. Results come back in reverse chronological order, so the most recent event is at the top.

Three timing properties determine what a query can find.

The first is latency. An activity normally becomes queryable within 1 minute of the moment it happened. Two categories can be slower: some `ccr_session_deleted` activities, and Security posture activities.

The second is retention. The feed keeps activities for 6 years.

The third is the starting point. Recording starts when the organization first enables the Compliance API, and anything that happened before then is not backfilled. An organization that enabled the API last month therefore should not expect the six-year window to be full. Access Transparency changes this picture in one respect: for an enrolled organization, those events are recorded even while the Compliance API is turned off, so the feed may contain some that predate first enablement.

Access depends on a scope, which is a permission carried by a key. The feed requires `read:compliance_activities`. Two types of key can call it: a Compliance Access Key (prefix `sk-ant-api01-...`) that carries the scope, and an Admin API key (prefix `sk-ant-admin01-...`). Whether a given key carries the scope depends on conditions established when the Compliance API is set up.